A regulatory affairs specialist finds her team's protocol draft swelling with step-by-step lab instructions and repeated visit dates. She wants to know what can be cut.

According to Section 8.1, Efficacy Assessments, of the FDA clinical protocol template in the anthropics/healthcare clinical-trial-protocol skill, the protocol should give a high-level discussion of all procedures. Detailed information can go in a MOP or SOP, separate study documents that hold procedural detail. The timing of procedures at each visit is captured in Section 1.3, Schedule of Activities (SoA), so time points need not be repeated in Section 8.1.

Some content has to stay. The protocol should justify any sensitive procedures, such as provocative testing or deception. It should also note where approaches to decrease variability are used, for example centralized laboratory assessments. She moves the instructions out, removes the duplicated dates and keeps those explanations.